**Read tools and write tools in the Trello connector for Claude: a comparison**

The Trello connector listed in the Claude marketplace gives Claude 15 tools for working with Trello. Sorting them by name yields eight read tools, six write tools and a single search tool, `trelloSearch`, which stands apart from the read and write naming pattern.

Six kinds of Trello object have both a read tool and a write tool:

- Boards: `trelloReadBoard` and `trelloWriteBoard`
- Cards: `trelloReadCard` and `trelloWriteCard`
- Checklists: `trelloReadChecklist` and `trelloWriteChecklist`
- Inbox: `trelloReadInbox` and `trelloWriteInbox`
- Lists: `trelloReadList` and `trelloWriteList`
- Planner: `trelloReadPlanner` and `trelloWritePlanner`

Two kinds of object appear on the read side only. Members are covered by `trelloReadMember` and workspaces by `trelloReadWorkspace`, and the marketplace listing shows no write tool for either. That gap explains the difference between the two counts. The six paired objects contribute six read tools and six write tools, the two unpaired objects raise the read total to eight, and `trelloSearch` brings the overall figure to 15.

The Inbox, one of the paired objects, also features in the listing's example requests. Under the use described as cleaning up and triaging to-dos automatically, the sample prompt is "Move everything in my Trello Inbox onto boards." Both objects named in that prompt, the Inbox and boards, belong to the group that has a read tool as well as a write tool.